**When an action stalls for approval or doesn't run**

An action that waits for a user's approval, or never runs, in a Claude Desktop session on Amazon Bedrock Mantle after February 16, 2027 may be one that needed a review and got none. From that date, Claude Code's built-in safety check no longer covers for a model provider that doesn't review actions. Where the provider does supply its review, nothing changes for sessions in Auto mode.